To see what a new AI security server would allow or deny on real Claude Enterprise traffic, without any verdict taking effect, an organization uses shadow mode. To have just a portion of requests inspected, it picks a rollout percentage. To exempt particular people, it uses exclusions, which work only for members who are both set to **Custom roles** and assigned a chosen role. All three belong to the gradual rollout options of Inference hooks.